`/claude-api prompt-audit`, the Claude Code command that checks prompts and request code for text written for a different model, does more than list findings. It goes on to propose edits as a diff and to name what it deliberately left alone. On a support-desk prompt, the untouched items were the refund window, the tone requirement, and the quality bar. The developer reviews a patch instead of a rewrite.